**Bigdata.com in the Claude Marketplace: What It Covers**

Bigdata.com is a listing in the Claude marketplace, at claude.com/marketplace/plugins/bigdata. It supplies financial news, SEC filings, earnings call transcripts, fundamentals, sentiment, market data and stock research for AI. Citation is central to how the listing presents the product: it says that every answer is cited and that "Every claim traces back to a real source."

The listing describes the underlying content as licensed and cited, spanning 25+ years. News makes up one part of it, drawn from 300+ premium news sources that include Benzinga and MT Newswires. Regulatory documents make up another part: 10-K, 10-Q and 8-K filings, which are reports that companies file with the SEC, plus filings from 50+ countries. The rest, by the listing's account, consists of earnings call transcripts, broker research, 30+ years of fundamentals, and sentiment signals.

Two time spans appear in that description, and they apply to different things. The figure of 25+ years is given for the licensed, cited content as a whole, while the figure of 30+ years is given for fundamentals.

Investors, analysts and portfolio managers are the intended users. The listing names the work it was built for: stock research, earnings previews and recaps, pre-FOMC briefings (prepared ahead of Federal Open Market Committee meetings), competitor tracking and due diligence. It also says that Bigdata.com connects in seconds, with no setup.